The most common authentication trap in the Anthropic CLI (`ant`) is a leftover credential in the shell. A key or token exported long ago takes priority over login profiles, so Claude API requests use it even after a successful browser sign-in. Look for a note on stderr, where `ant` mentions the override, and check `ant auth status` for the winning source. The variables responsible are `ANTHROPIC_API_KEY` and `ANTHROPIC_AUTH_TOKEN`. Only a profile given through `--profile`, on `ant` 2.17.0 or later, escapes them; every other profile is outranked until they are unset.